**Limiting what a Linked billing app can bill per month**

Customers who link their organization to a Linked billing app (Claude Platform OAuth, beta) can bound the monthly amount that the app's developer bills them. Both the person doing the linking and the customer's members with the Admin or Billing role in the Claude Console are subject to the rules on this amount. The approval page words it as a monthly spend limit, which is the same thing as the app's spend cap for that customer.